**The Dynatrace plugin for Claude Code: an overview**

The Dynatrace plugin is listed in the Claude marketplace on claude.com. It connects Claude Code to a user's Dynatrace environment, so that real data from that environment is pulled directly into the Claude Code session. Its listing names three jobs for this connection: investigating production issues, reviewing deployments, and checking for vulnerabilities.

Several kinds of data can be brought into the session. Root cause details are one kind. Logs, metrics and traces are three more, and CPU/memory profiling completes the list.

Two components make up the plugin. One is a set of Dynatrace Skills, described as Dynatrace observability skills. The other is the Dynatrace MCP server, which supplies live access to the platform. Used alongside each other, they let a user query a Dynatrace environment without leaving Claude Code.

Questions are asked in plain language. The marketplace listing describes the result as answers "grounded in what's actually happening in your environment, not just documentation summaries." That claim rests on the live data described above: the answer draws on information from the user's own environment instead of a restatement of documentation.